Allowed address ranges determine which MCP servers the proxy of a Claude Enterprise MCP tunnel will connect to. By default, only the RFC 1918 private ranges are allowed, and you can allow another address range for a server outside them. For any address that isn't in an allowed range, the proxy doesn't connect and logs `IP validation failed`. The proxy also reaches MCP servers over IPv4 only.